**Q: What goes into each test write-up in the claude-for-legal worker-classification skill?**

In this skill from Anthropic's employment-legal plugin, every applicable test gets its own block. It gives the test's name, its purpose (federal tax, state wage-hour, unemployment insurance and so on), a pinpoint citation to the statute, regulation or case, and a currency date showing when it was verified. A scoring table follows:

```
| Factor / prong | Intake facts | Signal / pass-fail |
```

The block then describes how the test weighs its factors, stated from research and not from memory: multi-factor balancing, conjunctive (each prong must be satisfied), or hybrid. It closes with one result, where IC means independent contractor:

```
[Employee-leaning / IC-leaning / Fails prong X / Uncertain — contested prong]
```